`option.WithHeader("anthropic-workspace-id", "wrkspc_...")` is the client option that tells the Claude API which workspace a Go client is working in. It applies when the API key in use is not scoped to one workspace. The first argument is the header name, and the second is the workspace id, which begins with `wrkspc_`. In Anthropic's Go SDK the option goes into the client constructor:

```go
client := anthropic.NewClient(option.WithHeader("anthropic-workspace-id", "wrkspc_..."))
```